Three limits govern what Claude can do in a user's localization projects. First, the user signs in with their own account and approves the access Claude gets. Second, Claude can only reach the organizations and projects available to that account. Third, tools that change files or publish content ask for confirmation before running. These conditions apply to the connector for General Translation, the AI localization platform for software teams.